Agents, skills and deployments each come out of an Anthropic Terraform provider import with values that you add by hand to the generated configuration:

- **Agents:** the URLs in `mcp_servers` are sensitive and are left `null`.
- **Skills:** files can't be imported and go in each skill's `file` blocks.
- **Deployments:** secrets for a GitHub repository can't be imported and go in write-only arguments, whose names end in `_wo`.

Make these edits before `terraform plan` and the `terraform apply` that finishes the import.